Samir is growing a solo practice. In one week he needs reading material for client conversations, a reminder of what clients told him last time, and results from his outreach campaign.

Connectors listed for Anthropic's Claude for Financial Advisors plugin address each need. On research, BlackRock brings Advisor Center's portfolio analytics, model portfolios and investment research resources. Capital Group, Franklin Templeton, Invesco, MSCI and Vanguard bring research, fund information or analytics, and Capital Group's pieces come with author, publish date and source link.

For what clients said, Wealthbox, Zocks, Jump and Nevis supply client records and meeting context. Zocks, for example, captures profiles, goals, life events and commitments. For outreach, FINNY connects Claude to campaign results by channel and sequence step, and it lets Samir enrich prospect lists from his CRM or upload new ones.